**Q: I already described my company while setting up another claude-for-legal plugin. Am I right that legal-builder-hub won't make me type all that again?**

That's right, provided the shared profile exists and you confirm it. The plugins in Anthropic's anthropics/claude-for-legal repository share a company profile at `~/.claude/plugins/config/claude-for-legal/company-profile.md`. When the legal-builder-hub cold-start interview finds that file, it has Claude read it and show a one-line confirmation:

> "You're [name], [practice setting], at [company], [industry], operating in [jurisdictions]. Right? (Or say 'update' to change the shared profile.)"

If you confirm, Claude skips the company questions and goes straight to the plugin-specific ones. Saying "update" lets you change the shared profile.